**Briefing: the Qase Test Management plugin for Claude**

Qase Test Management is a plugin listed on the Claude marketplace at claude.com/marketplace/plugins/qase-test-management. The page carries an "Add to Claude" link for adding the plugin to Claude. In the listing's own words, the plugin is a "Comprehensive integration with the Qase Test Management Platform."

**Scope.** According to the listing, the plugin lets users manage six kinds of objects in the Qase Test Management Platform: test cases, runs, plans, suites, environments, and milestones.

**Tools.** The listing names 13 tools, which divide into two groups by prefix. Eleven begin with `qase_`:

- `qase_api`
- `qase_case_upsert`
- `qase_ci_report`
- `qase_defect_upsert`
- `qase_discover_tools`
- `qase_get`
- `qase_project_context`
- `qase_regression_run`
- `qase_result_record`
- `qase_run_upsert`
- `qase_triage_defect`

The remaining two begin with `qql_`:

- `qql_help`
- `qql_search`

Some patterns run through the names. Three tools end in `_upsert`, namely `qase_case_upsert`, `qase_defect_upsert`, and `qase_run_upsert`. The word "defect" occurs in two names, `qase_defect_upsert` and `qase_triage_defect`, although defects are not among the six object types in the plugin's description. The word "run" also occurs twice, in `qase_regression_run` and `qase_run_upsert`, and runs are one of the six. The marketplace page presents the tools by name only, without a description of each one.